`$.env.get`, `$.settings.read`, and `$.env.set` are mods API calls that a Claude Code mod (a plugin running code inside Claude Code) uses on its environment. `$.env.get` and `$.settings.read` read environment variables and settings, which can hold API keys; `claude plugin validate` names each variable on an `env reads:` line. `$.env.set` sets an environment variable for Claude Code and for the commands and MCP servers it starts afterward, which can change what those programs run. An `env writes:` line names each variable that is set.